**Q: When a /math-proof:solo run ends, what do I see in the chat?**

A short reply. Once proof.md has been written, the math-proof plugin's solo skill for Claude Code has Claude respond briefly with two things. The first is where proof.md is. The second is whether the proof resolves the problem completely or, if it does not, what it leaves open, and that part is to be given in proof.md's own words. The mathematics itself lives in proof.md, the self-contained deliverable in the run directory, which defaults to `./math-proof-solo` under the current directory.